Evidence that Anthropic's beta Access Transparency transparency log contradicted its own past comes directly from the verifier's output. A checkpoint is a signed record of the log's tree size and root hash. When the tree size drops, or the log cannot be proven to extend your saved checkpoint, you receive the two checkpoints together with the proof. When one tree size appears under two different signed root hashes, you receive the conflicting pair. `axt-verify` ends with exit status `1` in these cases.